To get Claude Code's replies in Japanese, Spanish, French or another non-English language by default, write the language's name in a user, project, local or managed settings file. You don't pick from a list for responses, because the text goes straight to Claude as an instruction. Check your spelling, though: Claude Code never checks the value, and a typo is passed along unchanged with no error to alert you. The key is `language`, and it takes a string:

```json
{
  "language": "spanish"
}
```